**Who picks the surviving turns in Claude's keep-tail compaction, me or the server?**

You do. Keep-tail compaction (beta, header `compact-2026-09-04`) summarizes the older part of a conversation and resends the recent part verbatim, but the Claude API has no parameter that selects which turns are kept. Your code chooses a cut point, which is a position in your message history. Messages before that position go into the compaction request and get summarized. The message at that position and everything after it stay with you and are kept.

With ten messages of history and a cut just before the seventh, for instance, the first six are sent for compaction and the last four are kept. A different tail means moving the cut in your own code.